**Q: MCP elicitation: user clicks "No". Which action?**

Use `"decline"`. Elicitation is how a Model Context Protocol (MCP) server asks a user for information through the client, and in the 2026-07-28 specification `action: "decline"` reports that the user explicitly turned the request down. Clicking a button such as "Reject", "Decline" or "No" fits this action. The `content` field is typically omitted, so the client's response can be as short as this:

```json
{"action": "decline"}
```

This holds for form mode and URL mode alike. Reserve it for a deliberate refusal: a user who merely closes the dialog without choosing maps to `"cancel"` instead.